**Why logging message IDs pays off during a Safety Case**

Your own logs are the way to investigate a flagged message that the Safety Cases API returns without its text, which is why it helps to log message IDs. A read doesn't have to fail with an error status for this to come up: the response can arrive with the text missing. You recognize the case by a `null` value in `details.content`, sometimes accompanied by a `null` in `details.model`.